**Q: Import errors from hookify. What do I check?**

The README of the hookify plugin, found in Anthropic's claude-plugins-official repository, advises two checks for import errors. First, ensure that Python 3 is available by running:

```bash
python3 --version
```

Second, check that the hookify plugin itself is installed. Hookify requires Python 3.7+ and uses only the standard library, so it has no external dependencies to install. The plugin is part of the Claude Code Marketplace and should be auto-discovered when the marketplace is installed.